Does a Claude Enterprise custom role let its holders use a connector's `search_tickets` tool? One row that says so has a `resource` of type `connector_tool`, naming the `connector_id` and `tool_name`, alongside the `action` value `use`. Permissions can also target every connector, one connector, a connector OAuth scope, or the organization's product features. Whatever the target, the Admin API expresses the grant as a resource and action pair in an `rbac_role_permission` object.